The Quick Start Workflow in Anthropic's warehouse skill skeleton (June 3, 2026) gives Claude seven steps for a data request:

1. Check for red flags first: restricted/PII requests, gated domains, high-stakes asks.
2. Escalate out-of-scope requests.
3. Clarify the time period, segment and business decision.
4. Check for existing dashboards.
5. Identify the data source, preferring governed or aggregated tables.
6. Execute with required filters and adversarial review.
7. Deliver insights that show methodology.